Custom connector status, for embedded sites in Claude's MCP Apps, depends partly on the path of the connector's URL. The path must be lower-case and must not contain `%`, `;`, or `//`. With a capital letter or one of those characters in the path, the connector doesn't count as custom, and Claude blocks its origins. Embedded sites are the websites that an MCP App loads in an `<iframe>` inside its view.